A coding-assistant proxy keeps a hand-written table of which model names share a throttle, and the table breaks whenever a team switches between dated and undated names. Claude Platform's Rate Limits API supplies that mapping. Each `model_group` entry has a `models` list containing every model ID and alias that counts against the group: dated IDs such as `claude-sonnet-4-5-20250929` and undated aliases such as `claude-sonnet-4-5`. Any model string passed to the Messages API appears in exactly one such entry, so a dictionary works. In Python, with Admin API credentials:

```python
client = anthropic.Anthropic()

group_of = {}
for entry in client.organization.rate_limits.list(group_type="model_group"):
    for model in entry.models:
        group_of[model] = entry.group.id
```

The list covers only the models the organization has access to and can differ among organizations. A proxy serving two organizations builds one table for each.